**Where the new role goes when updating a workspace member**

When a Claude API request changes a member's role, the workspace and the user are already identified in the URL path, and the JSON body carries a single piece of information: the role the user should now have. The Update Workspace Member endpoint reads that role from one body parameter of type `WorkspaceRole`, named `workspace_role`.

```json
{
  "workspace_role": "workspace_user"
}
```